`input_schema` is the JSON Schema for a custom tool's input in Claude Managed Agents (beta). It accepts the keywords that MCP servers commonly emit, such as `additionalProperties` and `title`. It rejects reference keywords such as `$ref` wherever they appear in the schema. It also rejects `oneOf`, `anyOf`, and `allOf` at the top level. An MCP tool's `inputSchema` maps onto this field when the tool is wrapped as a custom tool.